Mythos models with version numbers (Claude Mythos 5.2, Claude Mythos 5.1 and Claude Mythos 5) can be given a task budget on four platforms: the Claude API, Claude Models on Google Cloud (Anthropic managed), Claude Models on Google Cloud (Google managed) and Microsoft Foundry (hosted on Anthropic). The budget is an advisory token total for an agentic loop, offered in beta through the Messages API. Neither Claude Platform on AWS nor Microsoft Foundry (hosted on Azure) includes a Mythos model in its task budget support.